Turning a model's raw intelligence into a working agent takes surrounding software: a loop, tools, context management and guardrails. Someone must decide which pieces belong there, and also which pieces can be removed as models improve. In its April 2026 Claude Platform article on the subject, Anthropic called this scaffolding the agent harness and called the practice of making those decisions agent harness design.